**Authenticating Claude Tag to an MCP server with an API key**

For a custom MCP server that takes an API key or token rather than a login, a Claude Tag admin gets the key from an account made for Claude, enters it as a request header, and clicks **Connect**. An expired key or token stays in place until the admin replaces it by hand. The tab for this setup is **Fixed headers**, although it reads **No sign-in** when Claude detects that the server requires no sign-in, and the header then goes in **Additional headers (optional)**.